Sharing a Claude chat with specific people, which means inviting them by email to view a snapshot of it, is included in every plan: Free, Pro, Max, Ultra, Team and Enterprise. The feature works on claude.ai on the web. It isn't yet possible to share this way from the Claude mobile app. That limit applies to the sender only, because a recipient can open a chat shared with them on any device.